**Tines' view of the Claude models**

Tines, which builds a workflow automation platform for security and IT teams, spoke favorably of Claude in Anthropic's case study on the company. Stephen O'Brien, the head of Tines' Product team, said, "We love the Claude family of models." His stated reason was that they have "consistently topped the leaderboards, with particularly impressive capabilities in code authoring and tool use." The remark covers the model family as a whole and is O'Brien's own assessment.